**Q: When inbox-manager hands an email to another skill, does that skill have to start from zero?**

No. Along with the full thread, the inbox-manager skill in Anthropic's Small Business plugin passes on what it already worked out during triage, so that the work is not repeated. Three things go with the handoff: which bucket (triage category) inbox-manager had put the item in, any deadline or amount it extracted, and whether anyone at the business already replied. A vendor invoice sent to `ap-processor`, for instance, would travel with the due date and the amount owed if inbox-manager had already pulled them out.